**With Remember installed, do I have to paste in or load the saved memory myself when I open Claude Code?**

You don't. When a Claude Code session starts, the Remember plugin automatically injects relevant memory into Claude's context, meaning the material Claude has available while it works with you. No command is needed to restore it. You simply start a new session, and Claude already has context from your previous work. That memory comes from the tiered daily logs that the plugin builds by extracting, summarizing and compressing your earlier conversations.